"Gentle Reminder — Good Customer Example" is a reference file in the invoice-chase skill, part of Anthropic's Small Business plugin in the GitHub repository anthropics/knowledge-work-plugins. It describes an invented customer, Acme Corp, whose USD 1,200 invoice is 18 days past due even though the company paid 5 of 5 prior invoices on time. The example assigns this customer the score `good-payer` and pairs that score with a Gentle tone for the reminder email.